Your own copy of a Claude API message thread is where you check for running async tool calls each time threshold compaction (beta) returns a `compaction` block. Go through every message you sent on the thread, the request that hit the trigger included, looking for a call whose latest `tool_result` has `status: "running"`. On a match, don't create a new thread. Send the full conversation without `thread`, keep the `compact_20260112` edit, and place the block after the earlier messages. Return to a thread only from a later block that has a summary and no call running at it.